AWS customers see different API listings for multi-call Claude responses depending on the offering. Claude Platform on AWS shows two entries for parallel tool use, the Messages API (Available) and Managed Agents (beta). Amazon Bedrock and Amazon Bedrock (bedrock-runtime) show a single entry with no Managed Agents, as do Claude Models on Google Cloud (Google managed) and Microsoft Foundry. On those four platforms the one listed API, Available for all models, is the Messages API.